A safety physician reviewing a drafted protocol wants a quick way to confirm that nothing is missing from the parts on patient harm and on data analysis.

The clinical-trial-protocol skill in Anthropic's anthropics/healthcare repository supplies exact counts in the quality checks that Claude is told to verify before finalizing Step 4, the operations and statistics step. Section 8 must be generated with all 9 AE/SAE subsections, numbered 8.3.1-8.3.9, where AE means adverse event and SAE means serious adverse event. Section 9 must be generated with all 10 statistical subsections, numbered 9.4.1-9.4.10.

To audit the draft, she can open `waypoints/04_protocol_operations.md`, which holds Sections 8-11, and count the headings. Nine subsections from 8.3.1 through 8.3.9 and ten from 9.4.1 through 9.4.10 meet these two checks; any gap in either sequence means a check has failed.